**We didn't build our own OAuth server, we pay for a hosted identity platform. What should I ask the vendor before we promise customers auto-connect in Claude?**

Confirm three capabilities. Auto-connect is Enterprise Managed Auth, available on Claude Team and Enterprise plans, in which Claude trades a signed JWT (the identity assertion) for an access token at your authorization server. A hosted platform playing that role must:

1. Support the JWT bearer grant defined in RFC 7523.
2. Run every validation check required for the identity assertion.
3. Be able to trust an issuer URL that doesn't belong to the customer's identity provider.

The third point comes up with Claude-issued assertions, whose issuer URL has the form `https://identity.anthropic.com/issuers/<issuer-id>` and belongs to the customer's Claude organization.